**Q: Embarrassing question. I just noticed that our server API key is literally `<pick-a-strong-server-api-key>`. It works on self-hosted Claude Managed Agents 0.17.0, so can it wait?**

Replace it. That string is the sample server API key, and it is publicly known, so it isn't a secret for your deployment.

It will also block your upgrade. Release 0.20.0 doesn't start while the sample key is configured, which means any deployment coming from 0.17.0 or earlier has to swap in a key of its own. If your settings hold other early shortcuts, check those too: 0.20.0 also refuses to start with `admin` granted to everyone or with an `issuer_url` that begins with `http://`.